The call in one response and its result at the top of the next: that split occurs on the Claude API when Claude directly requests a server tool such as `web_fetch` alongside a client tool. The second response starts with the block answering the previous `server_tool_use` `id`, adds newly generated content, and ends with its own `stop_reason`. Both responses belong to a single still-open assistant turn, to which the application's `tool_result` blocks are attached.